**Full method path for sending session events, Anthropic Ruby SDK?**

It is `client.beta.sessions.events.send_`, where `client` is an instance of `Anthropic::Client`. Read the chain from left to right: `beta`, then `sessions`, then `events`, then the method itself. The final character matters, since the Ruby method is named `send_` with a trailing underscore, and that underscore is easy to lose when typing the name from memory.

If you trace with OpenTelemetry, this is also the method to call inside one of your own spans, such as a `tracer.in_span("summarize_issues") do ... end` block, so that the SDK span and the Claude API span nest under your application's span.